**Choose organizations, Allow, and Allow by name on the Claude Git providers page**

**Choose organizations** is the button in the GitHub section of **Organization settings > Git providers** that an Owner on a Team or Enterprise plan clicks to start the allowed list. The Owner selects approved organizations in the table and clicks **Allow**, including those already linked, since they aren't allowed automatically. **Allow by name** covers personal accounts and organizations missing from the table, using a GitHub username or organization name. If a prompt asks the Owner to connect their own GitHub account first, doing so links no accounts.